"Top N only" is the label a skill must attach when a constrained QuickBooks aging call is all it has to work from, and the skill must also state that limit out loud. The underlying rule is that `summary.totalReceivables` and `summary.totalPayables` are never to be quoted from a constrained call, since its summary covers only the rows returned. Anthropic's Small Business plugin sets this out in `quickbooks-report-traps.md`.